**Prompt-only ways to improve Claude's problem solving**

*I can edit the prompt but not the API parameters. What's worth trying for sharper reasoning on pricing calculations?*

Three techniques apply to current Claude models, including Claude 4.6 and later and Claude Haiku 4.5:

1. Give a general instruction such as "think thoroughly" in place of prescriptive steps. It often yields better reasoning.
2. Add multishot worked examples, meaning several solved cases. Lay out each as a problem, the method to apply, and the expected answer. They shape how Claude approaches similar problems in its thinking blocks.
3. Ask for a self-check, such as "Before you finish, verify your answer against [test criteria]."

Skip the third on Claude Opus 5, which verifies well without it. There the request can cause over-verification, adding tokens and latency.